A generic-looking person, usually a synthetic-feeling Caucasian woman in her 20s, in a scene that reads as stock B-roll: this is the result that QuickDesign's skill for Claude attributes to Seedance 2.0 R2V (reference-to-video) when the avatar exists only as prose in the prompt. The model needs anchored references for three things, namely the scene or location, the avatar or creator, and the product. Claude therefore halts before generation if a UGC brief arrives with just a product photo. The instruction is Rule 11 of the QuickDesign CLI skill.